**Q: Am I right that Claude Security scans are charged by usage, so scanning more or bigger repos needs a bigger budget?**

Yes. According to Anthropic's AI-native SDLC playbook of August 21, 2026, scans in Claude Security, the hosted scheduled-scanning service then in public beta for Claude Enterprise organizations, are billed on consumption at Claude Mythos 5 rates. Claude Mythos 5 is the model the scans run on.

Using the feature requires Extra Usage to be turned on with a spend limit set, and the playbook advises matching that limit to the size and number of repositories being scanned. The limit is set centrally under the organization's admin controls.